Getting a stream to build the final message in the Claude API Rust SDK depends on one call being made before the request is awaited. The awaiting step closes the chain, and the call that enables message building sits directly ahead of it, attached to the result of `create_stream(params)`. That call is `accumulate()`:

```rust
let mut stream = client
    .messages()
    .create_stream(params)
    .accumulate()
    .await?;
```